Claude Mythos 5.2 is an Anthropic model that matches Claude Fable 5.2 in capabilities, specifications, and pricing. The difference between them is access: Claude Mythos 5.2 is offered only to organizations verified through Anthropic's verification programs, one example being the Cyber Verification Program. An organization can request access in either of two ways, by applying to the program that covers its use case or by contacting its account team.